A write failure on a customer-owned bucket should be reported to your Anthropic account team the moment you see it. The reason is data loss: retries run only for a limited time, Anthropic-managed storage isn't used as a substitute, and Anthropic deletes whatever never arrives in the bucket. These rules govern Sealed Safety Data, the encrypted prompts, responses, and model reasoning kept under Enterprise Frontier Safeguards, which is in beta.